**We push Claude Code managed settings both as a file and through server-managed settings. I figured that adding the workflow lock to one of them would be enough. True?**

Don't stop at one. When managed settings for Claude Code arrive from multiple places, such as a file and server-managed settings, set the same key in every one of them.

That applies to both keys for sessions where `ANTHROPIC_BASE_URL` points at an LLM gateway. To keep dynamic workflows off, set `disableWorkflows` to `true` in each place. To block gateways, set `allowedProviders` to `["anthropic"]` in each place. The `allowedProviders` option requires Claude Code v2.1.285 or later, and it also makes Claude Code refuse sessions on cloud providers such as Amazon Bedrock.